`client.beta.sessions.events.tool_runner()` (TypeScript: `client.beta.sessions.events.toolRunner()`; Go: `client.Beta.Sessions.Events.NewToolRunner()`) runs tool calls for a single, already-claimed session when given its ID and a tool list. It is one of three helpers that the Python, TypeScript and Go SDKs offer for self-hosted Claude Managed Agents (beta). `work.poller()` (TypeScript: `new WorkPoller()`; Go: `environments.NewWorkPoller()`) polls the queue and hands you each claimed session to handle as you decide, such as by launching a sandbox. `EnvironmentWorker` combines polling, setup and tool runs, and suits most cases.